**Questions and Answers: The Clarivate IPOne CompuMark Trademarks Plugin for Claude**

*Where is the plugin found?*
It is listed among the plugins in the Claude marketplace on claude.com, and it can be added to Claude from its page.

*How does it introduce itself?*
Its tagline reads "Trusted Trademark Intelligence from Clarivate CompuMark."

*What can a user do with search results?*
The listing describes four actions that the plugin's server, the Clarivate IPOne CompuMark Trademark MCP (Model Context Protocol) server, makes quick: assessing result volumes, retrieving record details, accessing goods text, and opening full-text records.

*Which kinds of work does the listing have in mind?*
Brand clearance, watch support, and trademark research workflows. The listing says that those four actions make the server "a strong fit" for all three.

*How many tools does it list, and how are they named?*
There are nine, all sharing the prefix `ip-one___`. Two names end in "search": `ip-one___trademark-search` and `ip-one___trademark-knockout-search`. Three extend the `trademark-search` stem: `ip-one___trademark-search-field-names`, `ip-one___trademark-search-field-operators`, and `ip-one___trademark-search-register-office-codes`. The last four are `ip-one___trademark-count`, `ip-one___trademark-content`, `ip-one___trademark-goods`, and `ip-one___trademark-fulltext`.

*What should be checked when writing a tool name?*
The prefix has a hyphen between `ip` and `one`, followed by three underscores. The words after the prefix are joined by hyphens, and `fulltext` is written as one word.